Lena, who looks after the servers for a book-club app, gets an odd report. A member taps to join the video discussion, receives a brand-new join pass, and is told right away that it is no longer valid.

For a Zoom Video SDK token that reports `token expired` immediately, the Video SDK Token Contract Test Spec in the partner-built Zoom plugin names two things to check: server clock drift and the TTL config. Clock drift means the server's time has slipped from the correct time. TTL is the token's time to live. Lena first verifies the clock on the machine that issues tokens, then reviews the configured lifetime, including any `expirationSeconds` override sent in the request. The `expiresAt` field in the token response gives her the absolute expiration timestamp to compare against.